**Q: Why does Claude Code act differently in a cloud session than on my laptop? Same repo, same account.**

A Claude Code cloud session doesn't run on your laptop. It runs in a cloud environment, on a different machine, working from a fresh clone of your repository. Locally, the terminal, the VS Code and JetBrains extensions, and the desktop app all read the same settings files, the JSON files such as `~/.claude/settings.json` that control the starting model, permissions and other behavior. The cloud session reads only some of those files, so a setting you rely on at your desk may never reach it. When behavior differs, start by finding out which file holds the setting, because the file decides whether a cloud session can see it.